Duplicate plugin versions are a risk when an upload to the Claude Plugins API is resent blindly, and there is no way to remove one version on its own. An uploader that calls Create a plugin or Create a version should first learn whether the failed attempt was stored. Because that lookup reads data, a key holding only `write:plugins` is insufficient and must also carry a read scope. The duplication is possible because no endpoint supports an `Idempotency-Key`.